**Q: `ant auth status` printed the following. Does it prove that my Claude API access is healthy?**

```text
Credentials
  (active) * Profile (user_oauth) [via active_config]       sk-ant-oat01-EXA...
...

Workspace
  (active) * Workspace                                      wrkspc_01... (Engineering)
```

A: It proves less than that. The output tells you what the `ant` CLI selected, not whether the selection works, because the command reports status and performs no health check. For the same reason, scripts shouldn't depend on its exit status.

Here is how to read it. In each of the two sections, `Credentials` and `Workspace`, the row marked `(active) *` is the one that won. Your credential is `Profile (user_oauth) [via active_config]`, holding an `sk-ant-oat01-` token, and your workspace is the `wrkspc_01...` one named Engineering.